**Counting the credentials a team of agents needs**

Take a lead agent with one MCP server and two subagents that each declare a further one. Authenticating them all in Claude Managed Agents, which is in beta, takes a vault credential for each of the three servers. The count covers all agents because servers and tools are declared per agent definition, whereas credentials are supplied once for the session and reach every thread. The parameter that carries them is `vault_ids`, passed when the session is created:

```python
session = client.beta.sessions.create(
    agent=lead_agent.id,
    environment_id=environment.id,
    vault_ids=[vault.id],
)
```

The call above uses the Python SDK.